`out_dir`, set to `os.path.join("session_files", session.id)`, gives each Claude Managed Agents (beta) session its own local download folder in Python. Calling `os.makedirs(out_dir, exist_ok=True)` creates it, and each output file is saved inside as `os.path.join(out_dir, f.id)`. The untrusted `f.filename` may be printed so a person recognizes the file, but it stays out of every path.

```python
import os

out_dir = os.path.join("session_files", session.id)
os.makedirs(out_dir, exist_ok=True)

out_path = os.path.join(out_dir, f.id)
client.beta.files.download(f.id).write_to_file(out_path)
print(f"Saved {f.filename} to {out_path}")
```